`inferenceBedrockAwsDir` ("AWS config directory") determines the folder from which Claude Desktop on 3P Code sessions over SSH read AWS config/credentials, under the user's home folder on the host. Three rules apply to that setup. The AWS files should be regular files and not links. They belong in a folder of their own. Any `credential_process` program should be kept in a location where the user cannot write.